**Already have a Console Admin API key? It won't save EFS storage**

A developer setting up Enterprise Frontier Safeguards (EFS, beta) for Claude on Google Cloud might expect an Admin API key from the Claude Console to cover every Admin API call. It falls short here, because such a key can't save buckets or keys. What works is a token obtained by signing in with admin access. Run `unset ANTHROPIC_API_KEY`, sign in with the `ant` CLI, and place the token in `ANTHROPIC_AUTH_TOKEN`:

```bash
ant auth login --profile admin --admin
export ANTHROPIC_AUTH_TOKEN=$(ant auth print-credentials --profile admin --access-token)
```